Three workload indicators in Anthropic's customer support agent guide suggest using a large language model (LLM) such as Claude to automate portions of support. With a high volume of repetitive queries, Claude handles many similar questions efficiently and frees human agents for more complex issues. With a 24/7 availability requirement, Claude provides support at all hours without fatigue. With rapid scaling during peak periods, Claude handles sudden increases in query volume with no need to hire and train additional staff.